Enterprise procurement teams expect to see written material such as product documentation, support playbooks and service-level agreements (SLAs), and a growing startup has to produce it and keep it current. Claude can be used both to draft these documents and to maintain them, which turns institutional knowledge into a system that scales. In Anthropic's Founder's Playbook, this conversion is the first step a Scale-stage startup takes toward enterprise-grade technical infrastructure.